**`ComplianceAPIInUseErrorDetails` (Claude API, Compliance Settings)**

`ComplianceAPIInUseErrorDetails` is an object type in the Claude API's Compliance Settings. It contains one listed field:

```
ComplianceAPIInUseErrorDetails object
  error_code: "compliance_api_in_use"
```

This is the type of the `details` field on the `compliance_api_in_use` error. That error has HTTP status 400 and indicates that the Compliance API can't be disabled because one of the organization's features requires it.